In a `download_started` entry, `url` holds the final address from which the file is served, after all redirects. The entry is part of `state_changes` in the `browser_state` block that an application returns for the Claude API's browser use tool (`browser_toolset_20260801`). The remote server controls this value, and it often carries signed credentials in its query string. Strip any query parameters you don't want in Claude's context, and sanitize the value both before reporting it and before using it in a filesystem path.